Wealth.com said on Anthropic's Claude for Financial Advisors page that advisors already trust it as "the system of record for the estate and tax positions their clients actually have." According to the company, that record can answer questions directly when used inside Claude. It added that every figure traces back to the document that produced it.